An engineering manager at an events company has to estimate staffing. His developer's Python agent is containerized, three hosts are on the table, and he wants to know how much of the operational work stays with his team under each one.

The Claude Cookbook guide "Hosting your agent" (May 22, 2026) answers this for the Claude Agent SDK by counting four jobs: spawn a container when work arrives, route each request to the container that owns its conversation, handle lifecycle (kill idle containers, restart crashed ones), and persist transcripts. On Docker, tier 1, the team does all four by hand. On Modal, tier 2, spawn and lifecycle are delegated to Modal. On Kubernetes, tier 3, all four are delegated to Kubernetes plus a small gateway, running on the company's own cluster. The agent container never changes, so his estimate needs no line for rewriting the agent.